**Changing the page size when listing skills in the Claude API**

Twenty results per page is the default size when skills are listed through the Claude API with `GET /v1/skills` (List Skills). A caller can shrink a page to a single skill or grow it to as many as 1000. The setting that controls this is the query parameter `limit`, an optional number accepted in the range 1 to 1000.

```
GET /v1/skills?limit=1000
```